`x-api-key:` and `Authorization: Bearer` are two Claude API request headers for two kinds of credential. The first carries an API key. The second carries an OAuth token, such as the one that `ant auth print-credentials --access-token` prints from an `ant` CLI login. Converting a raw curl or httpx script from a key to a token therefore means rewriting the header line; replacing only the secret value is not the conversion.

```sh
-H "Authorization: Bearer $(ant auth print-credentials --access-token)"
```